Wen maintains a server with a flexible tool: Claude supplies any endpoint path and query string, and the tool forwards the call. Its description reads only "Makes a request to the API." Wen wants this MCP connector (a server whose tools Claude can call) listed in Anthropic's directory.

That description fails review. A custom query tool, one that accepts freeform endpoint paths, query strings, or request bodies that the caller constructs, must include a link to the target API or its explicit name in the description. This wording passes:

```
Queries the Slack Web API, see https://api.slack.com/methods
```

Wen should rewrite the description the same way, naming or linking the API that the tool actually targets. The requirement applies only to custom query tools. Wen's other tools are purpose-built and call a fixed endpoint internally, so they don't need an API docs reference.